**Q: Code execution tool, Claude Opus 4.1 to Claude Opus 5.6: anything to change? We declare `code_execution_20250522`.**

Consider upgrading it to `code_execution_20260521`. That is the recommendation for anyone who uses `code_execution_20250522` and is moving from Claude Opus 4.1 to Claude Opus 5.6 on the Messages API.

While you have the tool list open, check the text editor tool too, because the rule for it is firm. Claude Opus 5.6 accepts only `text_editor_20250728`, declared with the name `str_replace_based_edit_tool`, and any code that uses the `undo_edit` command has to be removed.